**Q: What do I gain from `anthropic_beta_workspace` over `anthropic_workspace`, and can I keep both pointed at one workspace?**

In the Anthropic Terraform provider (`anthropics/anthropic`, in public beta), the `anthropic_beta_workspace` type adds one thing to what `anthropic_workspace` offers: `inference_data_privacy`, which attaches External Storage. Both types describe the same underlying workspace, and you should manage any given workspace with one of the two types, not both. If you need `inference_data_privacy` in order to attach External Storage, manage that workspace as `anthropic_beta_workspace`. A workspace already managed as `anthropic_workspace` has to be moved to the beta type, rather than declared a second time alongside the existing resource.